Suppose you resume a Python Agent SDK session that has a deferred tool call waiting, but the MCP server for that tool isn't connected. By default the call remains pending, and any prompt you supplied does not get to Claude; a prompt sent after resuming is treated the same as one included with the resume. You have two ways forward: restore the tool and resume with no prompt so the pending call executes first, or drop the call and go on without it. The final `ResultMessage` signals this situation with `stop_reason="tool_deferred_unavailable"`.